For on-demand compaction on the Claude API (beta `compact-2026-09-04`), size `max_tokens` so that the summary isn't cut off:

| Compaction request | `max_tokens` |
|---|---|
| General case | 16,000 or more |
| Streamed, `xhigh` effort | 64,000 |
| Streamed, `max` effort | the model's output limit |

A summary that runs out of room produces no `compaction` block; the 200 response then has empty `content` and `stop_reason` set to `max_tokens`.